# Incident Review: Scan Alerts Went Quiet After an SDK Upgrade

**Context.** A Claude Enterprise organization ran a Python job against the Plugins API. The job listed plugins through `client.organization.plugins.list` and raised an alert whenever a plugin's `content_scan.reason` equaled `credential-exposure`.

**Symptom.** After a dependency upgrade, the comparison stopped matching.

**Cause.** A request carrying the beta header `anthropic-beta: ce-plugins-2026-09-01` receives `content_scan.reason` values written with hyphens. Without the header the same value arrives with underscores, as `credential_exposure`. Some releases of the SDK and of the `ant` CLI attach that header on the caller's behalf. The job's old release did so and its new release did not.

**Fix.** Normalize before comparing:

```python
def normalize_reason(reason):
    return reason.replace("-", "_") if reason else None
```

**Theories ruled out along the way.**

- *A missing version header.* The SDKs, whose Python namespace for these endpoints is `client.organization`, send `anthropic-version` automatically, as does the CLI under `ant organization`.
- *A truncated list.* The job passed `limit=20`, and one engineer suspected that only 20 plugins were checked. Where the SDK or CLI fetches further pages itself, `limit` is the page size and places no cap on the total, so the loop visited every result.

**How the cause was confirmed.** An engineer repeated the list call by hand with the headers that a raw request carries, `x-api-key` and `anthropic-version: 2026-10-21`. (`content-type: application/json` is added only when there is a JSON body.) Sending the call once with the beta header and once without it showed both spellings.